`claude mcp add --scope project` shares an MCP server with a team using Claude Code. Run it in the repository's root folder, where it saves the server in `.mcp.json`, and commit that file so every clone has it:

```bash
claude mcp add --scope project rooms -- \
  uvx --from "mcp[cli]==2.4.0" mcp run path/to/server.py
```

Note that `path/to/server.py` is relative, which lets the start command work wherever a teammate cloned the repository. Claude Code runs that command on the teammate's own computer every time the teammate starts a session in the repository.